`claude --bg` starts a Claude Code background session from the shell, and it respects workspace trust. Run from a terminal in a directory you haven't trusted, it shows the workspace trust dialog before anything else. Accepting starts the session; declining makes Claude Code exit with no session started. In a context where the dialog can't be displayed, such as a script, the command exits with a `Workspace not trusted` error. Background sessions run with no terminal attached and are listed in agent view, which is in research preview.